**Q: Sometimes a person reads my MCP tool's results and sometimes code parses them. I assume JSON should be the default output?**

The recommended default is Markdown. The Node/TypeScript guide in the mcp-builder skill (anthropics/skills repository), which covers v1 of `@modelcontextprotocol/sdk` for projects already using v1, advises supporting multiple output formats through a `response_format` parameter validated with Zod:

```typescript
enum ResponseFormat {
  MARKDOWN = "markdown",
  JSON = "json"
}

const inputSchema = z.object({
  query: z.string(),
  response_format: z.nativeEnum(ResponseFormat)
    .default(ResponseFormat.MARKDOWN)
    .describe("Output format: 'markdown' for human-readable or 'json' for machine-readable")
});
```

Markdown serves human-readable output, and JSON serves machine-readable output. A caller that needs to parse the result passes `"json"` explicitly.